**Q: My MCP Registry publish job now says "invalid audience". I assume a token or secret is wrong, so I've been rechecking them all afternoon. Which one is it?**

Your secrets are not what this message points to. In a GitHub Actions workflow that publishes to the MCP Registry (in preview), "invalid audience" means the `mcp-publisher` binary, the command-line tool that logs in and publishes your server, is too old for the registry deployment it is talking to.

The example workflows pin that binary to one release through an environment variable:

```yaml
env:
  MCP_PUBLISHER_VERSION: v1.8.1
```

Change `MCP_PUBLISHER_VERSION` to a compatible release and run the workflow again. Checking secrets, or the `id-token: write` permission for OIDC, is the response to a different error, "Authentication failed".